An isolated container or virtual machine is the only place where Claude Code should be run with every permission check skipped. Outside such isolation, that level of freedom should not be used. The behavior matches what the `dangerously-skip-permissions` flag does, and among Claude Code's six permission modes it goes by the name Bypass permissions.